The Revyl plugin lets Claude start and stop live iOS and Android cloud devices, and capture screenshots of a running device to check a change. Starting a device has a cost, since it uses the organization's device time. For that reason, Revyl's Claude marketplace listing says Claude starts a device only when the user asks.